**The host preparation command for self-hosted memory stores**

This command creates the parent directory for Claude Managed Agents memory stores (beta) and assigns it to the current user:

```bash
sudo mkdir -p /mnt/memory && sudo chown "$USER" /mnt/memory
```

Run it ahead of starting the self-hosted worker, so that the user the worker runs as can write there. It does not apply to macOS. A Mac's root volume is read-only, `mkdir` cannot create `/mnt` on it, and the host needs a symbolic link to the data volume instead.